**Q: I keep a lot of diagrams as Mermaid and a few as SVG files. Am I right that the Lucid connector for Claude has tools to turn those into diagrams?**

You are right. The Lucid connector in the Claude marketplace lists three tools that build a diagram from another input:

```
lucid_create_diagram_from_mermaid
lucid_create_diagram_from_specification
lucid_convert_svg_to_diagram
```

For your Mermaid diagrams, the matching tool is `lucid_create_diagram_from_mermaid`. Your SVG files correspond to `lucid_convert_svg_to_diagram`, which by its name converts an SVG into a diagram. The remaining tool, `lucid_create_diagram_from_specification`, starts from a specification. All three are distinct from the connector's tools named for one diagram type, such as `lucid_create_mind_map`.